`psql`, `age` and `pg_restore` are chained into one command for a Docker Compose backup test of self-hosted Claude Managed Agents. It drops any earlier test database, creates a new one, and loads the decrypted backup. Run it in the Compose directory and leave the stack running.

```bash
docker compose exec -T postgres sh -c 'psql -U "$POSTGRES_USER" -d postgres \
    -c "DROP DATABASE IF EXISTS ${POSTGRES_DB}_restored" -c "CREATE DATABASE ${POSTGRES_DB}_restored"' \
  && age -d -i cma-backup.agekey cma_server-<old-version>.dump.age \
 | docker compose exec -T postgres sh -c 'pg_restore -U "$POSTGRES_USER" -d "${POSTGRES_DB}_restored" --no-owner --exit-on-error'
```

Put in your own backup and backup key paths. The container sets `$POSTGRES_USER` and `$POSTGRES_DB`, so don't change them.